**I've always treated effort as a loose hint that models half follow. Is that how it behaves on Claude Opus 4.8?**

No, it is followed closely. Claude Opus 4.8 respects the levels of the effort parameter strictly, and especially so at the low end. Running at `low` or `medium`, it scopes its work to what you asked for and does not go beyond the request. The benefit is better latency and lower cost. The accompanying risk is that moderately complex tasks at `low` can be under-thought. Choose the level deliberately, then: if Claude Opus 4.8 shows shallow reasoning on complex problems, raise effort to `high` or `xhigh` rather than prompting around it.